A telephony engineer at a car dealership group wants to trace calls that begin on the company's phone system and move into the support center. He has seen that analytics permissions often contain `dataset_` and guesses that this one does too.

The guess is wrong for three endpoints. The granular OAuth scopes reference in the Zoom plugin for Claude lists them under the Zoom Contact Center group Reports V2 (CX Analytics), with scopes (app permission strings) that carry no `dataset_` prefix. List historical Zoom Phone to Contact Center call journey data, the one he needs, uses `contact_center:read:call_journey_log:admin`. List operation logs uses `contact_center:read:operation_logs:admin`. List historical engagement log data uses `contact_center:read:engagement_log:admin`.

That last scope is easy to confuse with `contact_center:read:dataset_engagement:admin`, which belongs to a different endpoint, List historical engagement dataset data.